Subscribing an endpoint to `session.status_run_started`, `session.status_rescheduled` and `session.status_terminated` covers the Claude Managed Agents session status webhooks other than the idle event. The first fires whenever agent execution kicks off, meaning every transition to `running` and not only the first one. The second fires when a transient error has occurred and the session is retrying automatically. The third fires when the session ends, and a successful completion triggers it just as an error does. Each value arrives in the payload's `data.type` field, and the handler can fetch the session by `data.session_id` to see its current state.